**Does the sandbox's network policy cover web search?**

It does in one case only. A Claude Managed Agents (beta) environment with `limited` networking applies its `allowed_hosts` list to web search and web fetch. An `unrestricted` environment leaves them unbounded, and so does a self-hosted sandbox, because the web tools run on Anthropic's servers, beyond your firewall. Even under `limited` networking each tool should have a list of its own. That per-tool list, recommended for both tools in all environments, is `allowed_domains`.